**Decision guide: can the standard package be removed from this Windows device?**

This guide is for administrators of Claude Desktop on third-party (3P) who are replacing the standard package with an offline package of the same version. Answer it on each device, before removing that device's package.

The decision matters because of the gap between removal and provisioning. No user has Claude Desktop in that gap, and Windows can delete `C:\Users\<user>\AppData\Local\Packages\Claude_pzs8sxrjxfjjc` for each user, for example when the user signs in. For that reason, sign-ins, sign-outs and restarts all wait until provisioning succeeds.

From the system account or an elevated session, search every user's profile, including those of users who aren't signed in, for these folders:

* `C:\Users\<user>\AppData\Local\Packages\Claude_pzs8sxrjxfjjc\LocalCache\Local\Claude-3p`
* `C:\Users\<user>\AppData\Local\Packages\Claude_pzs8sxrjxfjjc\LocalCache\Roaming\Claude-3p`

Then take the first row that fits:

| What you find | Decision |
| - | - |
| At least one user has one of the two folders | Keep the package and contact your Anthropic representative |
| The Windows build is below 22000 (for example, Windows 10) | Keep the package and contact your Anthropic representative |
| You can't look in a profile, for example because its container isn't attached or access is denied | Keep the package and contact your Anthropic representative |
| Any other device | Go on to quit Claude Desktop and continue the replacement |

In the first two rows, the `Claude_pzs8sxrjxfjjc` folder can hold conversations and settings of Claude Desktop on 3P. On a device in the last row, those stay in `C:\Users\<user>\AppData\Local\Claude-3p`, outside the folder that Windows can delete. `Claude_pzs8sxrjxfjjc` can still contain data from Claude Desktop used outside 3P, and the later backup step covers its `LocalCache` folder.